**Q: Plugins in our local Code sessions in Claude Desktop are updating by themselves. When did that start, and how do I stop it?**

It started in Claude Desktop v7.37095.0 (2026-11-24), when local Code sessions began updating plugins automatically from marketplaces that have auto-update on in Claude Code.

Any one of three managed configuration keys also stops those updates:

- `disableAutoUpdates` set to `true`
- `disableNonessentialTelemetry` set to `true`
- `userPluginMarketplacesEnabled` set to `false`

Note the direction: the first two act when they are `true`, and the third acts when it is `false`. One exception covers all three keys. They do not stop the updates if Claude Code's own settings allow them, so check those settings if plugins keep updating.